**Briefing: "AI as an Engineering Leadership Multiplier"**

**What it is.** "AI as an Engineering Leadership Multiplier" is a webinar listed on claude.com and dated Oct 8, 2026, 12:00–1:00 PM PT. Its featured speaker is Sudheer Anne, Head of Engineering, Capital at Stripe.

**Whose views it carries.** The session belongs to the Guest Lecture: Leadership in Engineering series. Views expressed in it are the speakers' own, not Anthropic's.

**The argument behind it.** According to the webinar's description, most conversations about AI in engineering concentrate on how the IC role is changing, where IC stands for individual contributor. The description holds that the engineering leadership role is adapting as well. It names four expectations placed on today's leaders:

1. Absorbing more context.
2. Making higher-quality decisions.
3. Staying hands-on.
4. Creating clarity across a growing surface area.

All four, the description says, have to fit "within the same finite time."

**The approach and its limit.** In response to that pressure, the session explores practical ways to use AI as a leadership multiplier. The listing attaches a condition to this use: it should happen "without outsourcing judgment, accountability, or the human work of leadership." One of the stated learning goals repeats the condition in more detail. Attendees are to learn how to apply AI without giving up the parts of leadership that still require human judgment, accountability, trust, and authentic communication.